**When a removed member still appears in a Claude organization**

If someone you removed is still on the **Members** page at claude.ai, end their sign-ins first, which include Claude Code sign-ins on remote machines, by choosing **Sign out everywhere** from their row's menu. Organizations that use SCIM for membership have one more step, and an Owner has to do it: select **Check for updates** under **Directory sync** on that page, and then **Sync** in the dialog. Look at the page again after any sync is done. A member who is listed even then is a case for Anthropic support.